`verbatim`, `classify` and `free` are three of the column types in the `tabular-review` skill of Anthropic's `corporate-legal` plugin. A `verbatim` column returns an exact quote, character for character, and suits defined terms and operative clause language. A `classify` column returns one value from a fixed list the user defines, such as yes/no, present/absent, or clause variants like "sole consent" / "consent not unreasonably withheld" / "silent". A `free` column returns a short free-text summary and should be used sparingly, only when the other types don't fit, since it is the type that drifts.